**`ModeAgent.__init__` and the state it creates**

`ModeAgent.__init__` sets up everything that Anthropic's Python orchestration mode example for the Claude API (run with `claude-opus-5-6`) remembers about the mode, a session-level switch for fanning work out to subagents:

```python
def __init__(self, model: str, mode_on: bool = True):
    self.model = model
    self.mode_on = mode_on
    self.messages: list[dict] = []
    self._mode_announced = False
    self._exit_pending = False
    self._turns_since_reminder = 0
```

`mode_on` is the public flag and defaults to `True`. The three underscore fields are private bookkeeping for announcements, exit notices and refreshers. `self.messages` lives across calls to `turn()` and stores the whole conversation, including reminders sent as mid-conversation system messages, which need a supporting model and platform.